**Only the core Java library went Apache, correct?**

*My understanding was that the Claude API Java SDK relicensed its main artifact and left the other ones on MIT for now.*

That isn't how it works in Java. The move to the Apache License, Version 2.0 covers every artifact under `com.anthropic`, so you don't have to sort them into relicensed and not relicensed.

The change arrives with the Claude API Java SDK release that first uses API version `2026-10-21`. Earlier versions remain under the MIT License, which means the artifacts you pulled in with v2 keep the license they had. No code changes come with the relicensing. If you keep a list of dependency licenses, mark your `com.anthropic` entries as Apache 2.0 when you upgrade.